The `fraud-detection` skill in anthropics/healthcare follows a "render for review" rule. It tells Claude to write its referral packets to a local output directory and not to send or publish them on its own:

```
$CLAUDE_HEALTHCARE_DATA/fraud-detection/out/
```

What happens to the packets afterward is decided by the payer's SIU (special investigations unit) workflow. `$CLAUDE_HEALTHCARE_DATA` is the environment variable that sets the parent directory for the skill's data.